**Q: When should a regulatory development go up to senior counsel, according to Anthropic's compliance-check skill?**

A: The compliance-check skill in Anthropic's Legal Productivity Plugin says to escalate to senior counsel or leadership in five situations:

- A new regulation or guidance directly affects the organization's core business activities.
- An enforcement action in the organization's sector signals heightened regulatory scrutiny.
- An approaching compliance deadline requires organizational changes.
- A data transfer mechanism the organization relies on is challenged or invalidated.
- A regulatory authority initiates an inquiry or investigation involving the organization.

The skill assists with legal workflows and does not provide legal advice.